**Q: So my Zoom Meeting SDK app on Windows keeps printing "Still waiting..." and then dies with "ERROR: Authentication timeout after 30 seconds." I've regenerated my JWT three times now. It has to be the token, doesn't it?**

Probably not. The Zoom plugin's troubleshooting checklist, in Anthropic's knowledge-work-plugins repository, states that 99% of the time this timeout is caused by a missing Windows message loop and not by a JWT token problem. The telling symptom is that the `onAuthenticationReturn()` callback never fires at all. That differs from the case where the callback does fire with a non-success code, which the checklist handles separately. For the timeout, it directs you to add a `PeekMessage()` loop during the authentication wait and in the main event loop.